**The intended end state of a Telegram bot setup**

Every setup of the Telegram plugin for Claude Code is meant to finish locked down to a defined list of senders, according to the plugin's `/telegram:configure` skill in Anthropic's claude-plugins-official repository. The policy that hands out codes to people who DM the bot, `pairing`, serves only to collect user IDs not yet known, and its job ends when they have been collected. Claude is told always to offer the lockdown and never to present that temporary policy as right for the long term. The locked policy is `allowlist`.